Midway through a self-hosted Claude Managed Agents session, a shell command rewrites a glossary file in a downloaded memory store, and the next tool call reads the rewritten text. Nothing reaches Anthropic's hosted copy, yet the session keeps seeing the edit until the store itself next changes that memory. This is the expected behavior of a `read_only` store, which is guarded against upload and not against local modification. To stop the edit from happening at all, take the `bash` tool away from the agent or make the path a read-only mount.